"What did I get wrong?" is the question a lawyer should hear, alongside a summary, once setup of the IP Counsel (ip-legal) plugin has written their practice profile. Next comes an offer to try the plugin, either by running a proposed mark through clearance or by looking at the portfolio register. An offer to bulk-load that register and bring up upcoming renewals is added when an IP management system is connected. These are the final instructions to Claude in the `cold-start-interview` skill of Anthropic's claude-for-legal repository.